Without an MCP-level description of how OpenTelemetry trace context travels in the `_meta` field, Model Context Protocol (MCP) implementers could have read the convention in different ways, and proposals depending on it could not be finished. The pattern was described only outside the MCP specification. Bringing it in lets old and new implementations interoperate and lets SDKs both within and beyond the MCP organization be completed. These were the motives behind SEP-414, the MCP proposal dated 2025-04-25.